**Q: Is there a flag I can set on an individual Claude API call to skip EFS?**

No. On Claude Platform, once Enterprise Frontier Safeguards (EFS, in beta) is enabled in a workspace, it applies to every request to every model there. Models that don't require data retention are included, and a single workspace can't apply EFS to some models while leaving others out.

To use EFS for only part of your traffic, set up separate workspaces: one with EFS and one without. Then choose the workspace for each stream of traffic by API key or by workspace ID.